Computer science student Oluwaseun has raw text from a code change and wants to draw it as rows on a web page. He needs a structure that holds both the old and the new line numbers.

The playground skill's diff review template, in the playground plugin of anthropics/claude-plugins-official on GitHub, parses diffs into a JavaScript array called `diffData`. Each file object has a `file` path and `hunks`. Every hunk has a `header` (the `@@` line) and `lines`, and each line carries `type`, `oldNum`, `newNum` and `content`:

```javascript
const diffData = [
  {
    file: "path/to/file.py",
    hunks: [
      {
        header: "@@ -41,13 +41,13 @@ function context",
        lines: [
          { type: "context", oldNum: 41, newNum: 41, content: "unchanged line" },
          { type: "deletion", oldNum: 42, newNum: null, content: "removed line" },
          { type: "addition", oldNum: null, newNum: 42, content: "added line" },
        ]
      }
    ]
  }
];
```

The `type` is `context`, `deletion` or `addition`. In this sample data, `newNum` is null for the deletion and `oldNum` is null for the addition.